**Q: My understanding is that the top of the tax-season-organizer's estimated tax summary tells you which year's rate tables were used. Is that right?**

A: Yes. In the tax-season-organizer skill, part of Anthropic's Small Business plugin, the quarterly summary's header has two parts. The first is an H2 (second-level heading) reading "Estimated tax summary", along with the quarter and the tax year. Beneath it, a subline carries three items: the date the document was prepared, the year the rate tables came from, and the words "For review by your accountant." The tax year and the rate-table year are therefore listed as separate items, the first in the heading and the second in the subline.